**Q: I assumed zero data retention rules out exporting prompts and responses through OpenTelemetry on the Claude API. Am I stuck with metadata?**

You aren't. Full content, the OpenTelemetry content mode that puts model prompts and responses in spans, remains available with zero data retention. For Messages API requests, the Claude API keeps the exported content only in memory, and only until it has delivered that content to the destination. Claude Managed Agents is a separate case: it isn't eligible for zero data retention at all. Tracing Managed Agents sessions with OpenTelemetry has no effect on that product's data retention, which stays the same as it is without tracing.